What should a beekeeping co-op's overnight PHP job log when something goes wrong while an agent compiles hive-inspection reports? The developer wants a readable line every time, even if no explanation came along, and is unsure whether to quit at that point.

Claude Managed Agents reports problems on the session's event stream as `session.error` events. With the PHP SDK (`beta` namespace), the text is read defensively:

```php
foreach ($stream as $event) { // $stream comes from streamStream()
    if ($event->type === 'session.error') {
        printf("\n[Error: %s]", $event->error?->message ?? 'unknown');
    }
    if ($event->type === 'session.status_idle' && $event->stopReason->type !== 'requires_action') {
        break;
    }
    if ($event->type === 'session.status_terminated') {
        break;
    }
}
$stream->close();
```

The `?->` operator covers a missing error object, and `?? 'unknown'` supplies a fallback when there is no message. In this pattern the error is printed and the loop carries on. Only the two status events end it.